**Skipping manual JSON parsing in Ruby**

*Experienced with the Claude API, new to its Ruby SDK. With structured outputs, which request parameter takes my model class, and must I parse the reply text myself?*

Put the `Anthropic::BaseModel` subclass under `format` in `output_config`, then read `parsed_output` on the returned message. This request uses Claude Opus 5.6:

```ruby
class FamousNumber < Anthropic::BaseModel
  required :value, Float
end

class Output < Anthropic::BaseModel
  required :numbers, Anthropic::ArrayOf[FamousNumber]
end

message = client.messages.create(
  model: Anthropic::Model::CLAUDE_OPUS_5_6,
  max_tokens: 1024,
  messages: [{ role: "user", content: "give me some famous numbers" }],
  output_config: { format: Output }
)

message.parsed_output
```

You pass the class itself, `Output`, as the format. The last line returns an `Output` instance whose `numbers` field holds `FamousNumber` objects, so the typed result arrives without a parsing step of your own.